**Local forwarding proxy**

A local forwarding proxy runs on each device and signs in to the organization's proxy. Claude Desktop on 3P (a third-party provider deployment) may need one because the app can't prompt for a proxy username and password. Where the proxy requires sign-in, such as with NTLM, admins should plan extra web search testing before rollout. Hosting a remote MCP search server is another option.